**Q: I keep hearing "context engineering." As someone who has written prompts for years, isn't that just gathering the right material for the model?**

Choosing what to include is only one part of it. The core tension of context engineering is deciding not just what goes into a model's context, but where to put it and what to leave out. Placement matters because large language models weight the beginning and end of the context window more heavily than the middle. Omission matters because each piece you add pushes other pieces further toward that middle. When assembling context for Claude, ask three questions about each item: does it belong, where should it sit, and would the prompt be stronger without it?